**Q: I'm new to the Claude Security plugin and trying to read its fix record. Which fields can I count on seeing in every entry, whatever happened to the finding?**

Three. The Claude Security plugin for Claude Code records its fix job in `patches.json`, with one entry, called a unit, per selected finding. Each unit always has an `id`, a `title` and a `status`. The `title` is the finding's title, quoted. The `status` is one of `patch_written`, `declined` or `skipped_stale`. The `id` is the finding id and must match the pattern `^F[0-9]{1,9}$`, meaning the letter F followed by one to nine digits, as in `F1` or `F5`. That id is the only value derived from the report that is acted on.